The separate intent classifier, an optional routing step for Claude support chatbots that handle highly varied tasks, has a cost in speed. It directs the customer's initial query toward a specialized conversation, and doing so requires an additional call to Claude. That added call can increase latency, so a developer weighs it against the benefit of routing.